**Q: I've got a user with a lot of Zoom meetings and one API call doesn't seem to cover them all. How am I supposed to fetch every page?**

Loop on a page token. The `listAllMeetings(accessToken, userId = 'me')` Node.js function in the partner-built Zoom plugin's meeting-lifecycle example repeatedly calls `GET /v2/users/${userId}/meetings` with `type: 'scheduled'` and `page_size: 300`:

```javascript
const params = new URLSearchParams({
  type: 'scheduled',
  page_size: 300,
  ...(nextPageToken && { next_page_token: nextPageToken })
});
```

After each response it appends that page's meetings and reads the next token:

```javascript
allMeetings = allMeetings.concat(data.meetings);

nextPageToken = data.next_page_token;
if (!nextPageToken) break;
```

`nextPageToken` starts as an empty string, so the first request omits `next_page_token`. Later requests send back the token from the previous response, and the `while (true)` loop ends once that token is empty.